The learning team at a publishing house emails Claude tips to colleagues who rarely use it, and a weekly script builds the mailing list from usage numbers. Since the script moved to API version `2026-10-21`, it finds no addresses, and the activity overview at the top of its report is blank.

Both symptoms come from renamed response fields in the Claude Enterprise Analytics API. Version `2026-10-21` no longer includes the old names. In per-user usage reports and per-user cost reports, the address moved from `actor.email` to `actor.email_address`. For activity summaries, the field `summaries` became `data`. With responses parsed into Python dicts, the edits look like this:

```python
# Before
email = row["actor"]["email"]
items = response["summaries"]

# After
email = row["actor"]["email_address"]
items = response["data"]
```